**Q: I pointed `claudeCode.claudeProcessWrapper` at an older `claude` install and now VS Code gives me `unknown option` errors. Why?**

Check the binary's version. The Claude Code VS Code extension passes the bundled binary's path as the first argument to the executable named in that setting. A `claude` binary earlier than Claude Code v2.1.339 reads that path as a prompt and can fail with `unknown option` errors.

One fix is to use a binary from v2.1.339 or later. To keep the earlier one on macOS or Linux, set `claudeProcessWrapper` to an executable shell script that drops its first argument and passes the rest to that binary:

```sh
#!/bin/sh
shift
exec /path/to/older/claude "$@"
```